Four tickets about encryption landed on the board of a language-learning platform, unsorted, and two engineers are debating which to pick up first. The platform serves Claude to schools from Google Cloud and wants a key under its own control.

Enterprise Frontier Safeguards (EFS, in beta) supports this optional key, and the work runs in one order:

1. Create a Cloud KMS key ring and key with `gcloud kms keyrings create` and `gcloud kms keys create`.
2. Grant the EFS key service access with `gcloud kms keys add-iam-policy-binding`, for each region that the key serves.
3. Register the key with Anthropic (`client.organization.external_keys.create` in the Python SDK) and save the returned ID, which starts with `ekey_`.
4. Pass that ID per region in `external_key_ids` to the data controls API.

Steps 3 and 4 need an `ant` CLI admin token. Disabling the key later stops end customers' requests.